Reader agents are the only subagents in the design of Contract Reasoning, the contracts skill in Anthropic's experimental Claude for Healthcare plugin. They are spawned as plain typed Agent calls. Two definitions exist, `documents-reader-mcp.md` for MCP tools and `documents-reader-cli.md` for the CLI transport. Readers run for the rescue pass, which handles documents the direct sweep couldn't finish, and on surfaces without a `claude` CLI.